**Restarting Remote Control under a service manager**

A service manager that keeps Claude Code's Remote Control running can use the exit status of the process to decide on a restart. As of version 2.1.325, released November 13, 2026, status 69 meant that registration had failed, and status 4 meant that the process had stopped on its own. A single-session run still ended with 0 when it stopped by itself. These codes belong to the `claude remote-control` command.